"I approved it, so why didn't the label print?" asks a warehouse lead at a candle maker. The agent asked to print a shipping label through a function on the company's own server, the lead said yes, and nothing came out of the printer.

In Claude Managed Agents (beta), a custom tool is one that your system runs. When its `agent.custom_tool_use` event has `evaluated_permission` set to `ask`, it takes the same `user.tool_confirmation` event as other tool calls. Allowing the call doesn't execute it: your client must still run the tool and send a `user.custom_tool_result`. In Python, with `call_tool` as your own function:

```python
client.beta.sessions.events.send(
    session.id,
    events=[
        {
            "type": "user.tool_confirmation",
            "tool_use_id": event.id,
            "result": "allow",
        },
    ],
)
client.beta.sessions.events.send(
    session.id,
    events=[
        {
            "type": "user.custom_tool_result",
            "custom_tool_use_id": event.id,
            "content": [
                {"type": "text", "text": call_tool(event.name, event.input)}
            ],
        },
    ],
)
```

The confirmation carries the event ID in `tool_use_id`, while the result carries it in `custom_tool_use_id`.